Anthropic's Financial Analysis Solution (FAS) is a production-ready foundation for building AI agents geared specifically toward financial services use cases. Financial institutions can use it in addition to Claude in Amazon Bedrock. As described in Anthropic's financial services guide to building autonomous AI agents, FAS accelerates agent development through pre-built integrations with over 10 financial data providers.